In the `.env` file of self-hosted Claude Managed Agents on Docker Compose, `CMA_SANDBOX_WORKSPACE_KEEP` defines the idle limit, meaning how long a session's `/workspace` volume can go idle. Its default is 7 days. The check that enforces the limit runs hourly or at a restart. Once an agent is unpaused, the first such check can delete any volume that is over the limit, and time spent paused can count toward it. Resetting each session's idle time just before unpausing guards against that deletion.